Enable the Compliance API before you try to put its scopes on a new key in a Claude Enterprise organization. Once the API is enabled, you can create an Enterprise Admin API key and select Compliance API scopes for it. If those are the only scopes you select, the key also goes by a second name, Compliance Access Key. Both names then refer to the same credential.